# Code review: gateway headers and credentials in a Claude Code project

A teammate proposes a project settings file and a helper script for the team's LLM gateway, the proxy that sits between Claude Code and the model provider.

```json
{
  "env": {
    "ANTHROPIC_CUSTOM_HEADERS": "X-Org-Route: prod
X-Tenant: example"
  }
}
```

```bash
#!/bin/bash
echo "Fetching gateway key..."
vault kv get -field=api_key secret/llm-gateway/claude-code
```

**Comment 1: the JSON string is broken across lines.** JSON doesn't allow that. Separate the header pairs with `\n`:

```json
{
  "env": {
    "ANTHROPIC_CUSTOM_HEADERS": "X-Org-Route: prod\nX-Tenant: example"
  }
}
```

**Comment 2: expect an approval requirement.** Routing and tenant header names like `X-Org-Route` and `X-Tenant` count as headers that need approval. Because they come from a project settings file, Claude Code applies them under its rules for when it applies `env` values.

**Comment 3: delete the `echo`.** The script is meant as the `apiKeyHelper`, the command Claude Code runs through the system shell to get the credential from stdout. It has to print the credential alone. On Claude Code v2.1.227 or later, the "Fetching" line makes the helper fail.

**Comment 4: the credential header is already covered.** The author asked whether the gateway wants `Authorization` or `x-api-key`. Claude Code sends the helper's value in both, so either kind of gateway accepts it.

**Comment 5: the planned short-lived token.** If the team later sends an expiring token in an additional header, use the `customHeadersHelper` settings key, whose command prints the header as JSON. Credentials for `Authorization` or `x-api-key` stay with `apiKeyHelper`.